**Half my folders aren't git repos. How do I show the branch in my Claude Code status line without git errors in those?**

Follow the multi-line status line example for Claude Code, which gets the branch from `git branch --show-current` and drops the branch segment outside a repository. Bash starts with an empty string and fills it only if a repository check succeeds:

```bash
BRANCH=""
git rev-parse --git-dir > /dev/null 2>&1 && BRANCH=" | 🌿 $(git branch --show-current 2>/dev/null)"
```

Python wraps the call in try/except and discards stderr:

```python
try:
    branch = subprocess.check_output(['git', 'branch', '--show-current'], text=True, stderr=subprocess.DEVNULL).strip()
    branch = f" | 🌿 {branch}" if branch else ""
except:
    branch = ""
```

Node.js puts `execSync` in try/catch with `stdio: ['pipe', 'pipe', 'ignore']` to suppress stderr.